**Q: My connection hung halfway through a long Claude Code reply, after it had written some text and finished a tool call. I assumed it would throw everything away and start over, but it didn't. Why?**

Claude Code treats a mid-response stall differently from an early one. If it aborts the stalled connection after Claude has completed a block of text or a tool call, or started one after finishing its thinking, but before the response is finished, it keeps what Claude completed and continues the turn from any finished tool calls. It also shows the notice `The response above may be incomplete`. Re-running the request could execute the same tool calls twice. In a non-interactive session, and for a subagent's response in any session, Claude Code may first prompt Claude to continue the response.